A product manager at a software startup has benchmark scores that keep rising while users quietly ignore the AI's edits, and she needs a measure closer to real usefulness. Spellbook, whose Claude-powered agents suggest contract changes to lawyers, tracks acceptance. "For every suggestion we provide, we measure how many actually get accepted by a user," said Scott Stevenson, CEO and co-founder of Spellbook. He explained why the company prefers it to an eval, meaning a fixed test of model output: "We think that's better than an eval, because it measures the subjective preferences of the user and whether we're meeting them." In practice the method is to log each suggestion the product makes and count how many the lawyer keeps.